**What a batch result contains: reading entries in the Claude Ruby SDK**

Once a Message Batch (a group of Claude API requests processed together) has ended, its output is read as a sequence of entries from `results_streaming`. An entry wraps a result, available as `entry.result`, and the result's `type` says how the request turned out. Four types exist: `:succeeded`, `:errored`, `:canceled` and `:expired`. Since the type decides what to read next, a `case result.type` statement is the natural structure for handling an entry.

The name `:succeeded` promises less than it seems to. A refused reply falls under this type, and so does a reply that was cut off. The field that must be checked is `result.message.stop_reason`, and a program should look at it before using the reply as a finished answer.

The reply's text is not a single field. `result.message.content` is a list of blocks, each with its own `type`. The usual extraction keeps the blocks whose type is `:text`, takes their `text`, and joins the pieces into one string.

```ruby
client.messages.batches.results_streaming(batch.id).each do |entry|
  result = entry.result
  case result.type
  when :succeeded
    text = result.message.content.filter_map { |block| block.text if block.type == :text }.join
    puts "[#{entry.custom_id}] #{result.message.stop_reason}: #{text}"
  when :errored, :canceled, :expired
    puts "[#{entry.custom_id}] #{result.type}"
  end
end
```

Here `filter_map` discards the `nil` produced for every non-text block, and the stop reason is printed ahead of the text so that it is visible beside each reply.